Background cleanup jobs that rewrite old messages have to skip any message currently out for summarizing. Those messages will soon stop being sent, but the turns that remain are validated against their state at the time the summary was requested. The hands-off period runs from sending that request to the first request that carries the returned `compaction` block, in Claude API on-demand compaction (beta `compact-2026-09-04`).